**Claude Fable 5 and the recommended wait-answer text**

The recommended wait-answer text is wording that an application puts in its result for Claude's `wait` call when using async tools on the Claude Messages API. Together with a tool that sends the user a message, such as `send_to_user`, it raises the chance that Claude's reply or report reaches the application. Neither is a guarantee: Claude can still write text and then call `wait`, and on some models that text may not come back as a `text` block. The wording helps less on Claude Fable 5 than on the other models.